**New to this: in the Compliance API's Security posture results, does `rating: "passed"` mean the setting is actually configured correctly, and `failed` that the page shows red?**

Neither reading is safe alone. Each control has a `rating` and a `status` that gives the reason for it, so check both.

`passed` takes in every control where someone accepted the risk and that acceptance is in effect. Find those by `status`: `failed_check_accepted_risk` (an automatic check that fails) and `attested_accepted_risk` (a manual control).

`failed` takes in controls that a person attested as Failed (`control_failed`). It also holds automatic controls whose check fails while a Completed attestation is in effect. The Security posture page displays that last group as Passed, although the API rates them `failed`.